# Questions about tidying up Claude Code scheduled tasks and their runs

These answers cover cloud scheduled tasks in Claude Code, formerly routines, which are in research preview on Pro, Max, Ultra, Team, and Enterprise plans. A task is the saved configuration, and a run is one session that the task started.

**How do I rename or remove a single run?**
Click the run on the task's detail page to open it as a full session, then use the **⋯** menu beside the session title to rename, archive, or delete that session. The same view lets you see what Claude did, review changes, create a pull request, or keep the conversation going.

**I archived a successful run and it now says Cancelled. Did I break something?**
No. **Cancelled** means the run didn't fail and its session was archived, so archiving a succeeded run produces exactly this label. Nothing in the task needs to change.

**How is that different from Failed?**
**Failed** means the session didn't finish normally. It may have stopped unexpectedly, ended on an error, or been archived before the run started.

**Can I stop a task without losing its setup?**
Yes. The on/off switch at the top of the detail page pauses and resumes the schedule. While paused, the task keeps its configuration and doesn't run until you turn it on again.

**Can I start a run ahead of schedule?**
Click **Run now** on the detail page, and the run begins immediately.

**How do I remove the task itself?**
Open the menu next to the task's name on the detail page and select **Delete**.

**Can a task disappear without my deleting it?**
It can. A task that turns itself off, such as after a one-off run, and remains off for 30 days may be deleted automatically.